**Choosing a certificate authority for an MCP tunnel in Claude Enterprise**

A team that supplies its own certificates to an MCP tunnel in Claude Enterprise uploads a certificate authority (CA), which is the certificate that signs other certificates. Only one kind of CA qualifies: a private, self-signed root that is dedicated to the tunnel. This guide goes through the candidates a team is likely to have on hand.

*A root that the public already trusts.* Anthropic refuses a publicly trusted root, because the CA must be private.

*An intermediate CA from an existing hierarchy.* An intermediate is signed by another CA, so it fails the self-signed root rule. This choice is easy to miss, because the upload finishes without an error. The problem appears afterward: when the tunnel has no other CA, every request fails.

*A private root that already signs certificates for other systems.* It has the right type but the wrong use, since the CA must be dedicated to the tunnel.

*A new private root made for the tunnel alone.* This candidate satisfies both the type rule and the use rule. Give a new CA an ECDSA key on the named curve P-384. The named curves P-256 and P-521 are also permitted for an ECDSA CA key, but P-384 is the choice to make when creating a CA from scratch.

Whichever CA is picked, an accepted upload is not proof that it meets every requirement, as the intermediate case shows. The CA has its own list of requirements, and a server certificate issued from it has a separate list, so check any such server certificate too.